**Ported a prompt to Claude and the boxes got sloppy**

*Our old pipeline's prompt says "Return bounding box coordinates between `0` and `1000`." I reused it word for word on the Claude API, and results are disappointing. What should change?*

That sentence should go. It asks for normalized coordinates, meaning values scaled to a fixed range, and Claude does not work well with such requests. Claude works best with absolute pixel coordinates, requested explicitly:

```text
Return the bounding box of each table as [x1, y1, x2, y2] (top-left and bottom-right corners) in pixel coordinates.
```

Your downstream code can keep its 0–1000 range. Convert in the application: divide each x by the width and each y by the height of the image as Claude resized it, then multiply by 1000.